`structuredContent`, the structured value in a Model Context Protocol (MCP) tool result, was defined as `{ [key: string]: unknown }` before SEP-2106 (created 2026-01-06). That type is an object with string keys, so a tool could not return a top-level array. Developers had to place the array inside a container object, as a weather tool would with its hourly forecasts:

```json
{
  "forecasts": [
    { "hour": "09:00", "temp": 68, "conditions": "sunny" }
  ]
}
```